No new agent version should be promoted to the deployment until its evals have been run again. Those evals draw on a golden set of the founder's real past cases, of which only the first is used as build input while the others are held back, and each run is graded by the rubric. A founder without past cases still finishes with one, because the day's verified output is saved as case 1 at close. Anthropic's launch-your-agent skill for Claude Code applies this eval approach to agents built on Claude Managed Agents.